**Q: My Zoom integration fails the moment it tries to authenticate. I'm requesting tokens from `https://zoom.us/oauth/token`. That's the right URL, isn't it?**

Yes, `https://zoom.us/oauth/token` is the token URL given by the REST API preflight runbook in the partner-built Zoom plugin (in Anthropic's knowledge-work-plugins repository). Since your URL matches, look at the other half of the runbook's first check, which is the OAuth flow. The integration should use the flow that matches its use case, and the runbook lists four: S2S (server-to-server), User, PKCE and Device. According to the runbook, either a wrong flow or a wrong token endpoint causes immediate auth failures, which fits what you're seeing.